**sec-default keeps its seat for the session**

`sec-default`, Claude Code's built-in security mod for organizations, stays seated in the plugin chain until the session ends once the machine's managed settings, the plan or the HIPAA mod has seated it. A later reload at which the plan reads differently does not unseat it; examples are an `apiKeyHelper` that appeared in a person's settings, or another sign-in. The organization's own `prependPlugins` list, which defines the tier above a person's plugins, still decides at every reload, Cowork cloud sessions that ask their organization for managed settings apart.